An analyst builds dashboards from Claude Code metrics exported with `OTEL_METRICS_EXPORTER=prometheus`. Her administrator says machine names are switched on, but she can't find them on the usage metrics.

With `OTEL_RESOURCE_INCLUDE_HOST=1` (Claude Code v2.1.326 or later), `host.name` and `host.id` are resource attributes rather than datapoint attributes, and a metrics backend may not surface those. Under the `prometheus` exporter, they show up as the `host_name` and `host_id` labels of the `target_info` metric, so that is the metric she should query.

A colleague on another backend that hides resource attributes has two options. He can look in the resource block of Claude Code's events and traces (beta). He can also declare the host name himself in `OTEL_RESOURCE_ATTRIBUTES`, which by default reaches metric datapoints too.